**Our practice keeps getting Medicare denials after the fact. Could Claude help us check coverage before we do a procedure or order equipment?**

That use is called pre-service coverage verification, and the CMS Coverage connector in Claude supports it. Providers can check Medicare Part B coverage and medical necessity requirements ahead of performing a procedure or prescribing equipment, which helps avoid claim denials and helps patients understand their coverage. Try a prompt such as "What are the medical necessity criteria for home oxygen therapy in California?"

If you have prior authorization specialists, they can use the same connector to research the coverage criteria and documentation standards for their authorization requests. Checks on Part A inpatient stays or Part D formularies need another resource, since the connector doesn't include them.